`mobile-sign-up-testing` is the mobile-app skill in the Proxy Mail QA plugin, which is listed in the Claude marketplace. It tests sign-up, email verification codes, magic links and password resets in iOS, Android, React Native, Expo and Flutter apps, and it uses disposable Proxy Mail QA inboxes to do so. Driving the iOS Simulator is one of the ways the skill runs its tests.